**Closing a mod's pane while one of its fields has focus**

Someone typing in an input field of a pane that a Claude Code mod has drawn can dismiss the whole pane without leaving the field first. The default keys are Ctrl+X followed by X. This works because the action behind them, `pane:close`, is available in two keybinding contexts: `Pane`, for the pane itself, and `PaneField`, for a focused input field or select in it. Scrolling and resizing a pane are `Pane` actions. This `~/.claude/keybindings.json` entry writes out the default close chord for `PaneField`:

```json
{
  "bindings": [
    {
      "context": "PaneField",
      "bindings": {
        "ctrl+x x": "pane:close"
      }
    }
  ]
}
```